**Porting a browser agent from Python to TypeScript**

*My Python version opens the provider's driver in a `with` block. What's the TypeScript equivalent, and do the method names differ?*

Use `try`/`finally` and close the driver yourself, since the tool runner never closes it. The runner method is `toolRunner` in TypeScript, and you iterate with `for await`. Here is the beta browser toolset in Anthropic's TypeScript SDK with `claude-opus-5-6` on the Claude API:

```typescript
import Anthropic from "@anthropic-ai/sdk";
import { ExampleBrowser } from "example-browser-provider"; // made-up provider

const client = new Anthropic();
const browser = new ExampleBrowser();
try {
  const runner = client.beta.messages.toolRunner({
    model: "claude-opus-5-6",
    max_tokens: 1024,
    tools: [browser],
    messages: [{ role: "user", content: "Open example.com and tell me its heading." }]
  });
  for await (const message of runner) {
    console.log(message);
  }
} finally {
  await browser.close();
}
```

`ExampleBrowser` and its package are invented stand-ins, so replace them with a real provider's driver class and package.